**Writing a pre-upload linter for Claude Skills. What should it check in the frontmatter?**

A custom Agent Skill's `SKILL.md` file carries YAML frontmatter with two fields, and the Skills API sets rules for each.

The `name` can be at most 64 characters and may use only lowercase letters, numbers and hyphens. It can't contain XML tags or the reserved words `anthropic` and `claude`. The `description` must be non-empty, can be at most 1,024 characters, and can't contain XML tags.

This frontmatter passes:

```yaml
---
name: invoice-checker-2
description: Compares invoice totals with purchase orders.
---
```

Good failing cases for your tests are `Invoice-Checker` (uppercase), `invoice_checker` (underscore) and `anthropic-invoices` (reserved word).